Six interruptions per feature was the starting point on day one, when a human approval gate followed each pipeline phase. By day 45 nobody was in the loop, and the system placed real phone calls and performed real validation while running headless. Getting there required 40 days and 23 design decisions, according to Michael Carpenter, the Twilio Director of Product who built this Claude Code system, called the Feature Factory.